The path `/v1/organizations/users/{user_id}/sign_out`, called with `POST`, signs a member of a Claude Enterprise organization out everywhere without removing them from the organization. It belongs to the Admin API and is in beta. The `user_id` segment takes the `id` returned by looking the member up by email address. For the lost-device workflow, create an Enterprise Admin API key that holds both `write:members` and `read:members`, and do it ahead of any incident. Member `POST` requests need the first scope, and the email lookup, a member `GET`, needs the second.